**Claude's scripts have to parse what my inventory tool returns. Where do I tell it the shape of the output?**

Put it in the tool's `description`. With programmatic tool calling on the Claude API, the code Claude writes in a code execution container receives your result as a string. If the description states that the tool returns JSON, a supported model such as `claude-opus-5-6` attempts to deserialize the result and process it in code. The more detail you give about the output schema, the better it can handle the response programmatically, so spell out the fields and their types.

```json
{
  "name": "list_stock",
  "description": "List stock for a warehouse. Returns a JSON array of objects with sku (string) and quantity (integer).",
  "input_schema": {
    "type": "object",
    "properties": { "warehouse": { "type": "string" } },
    "required": ["warehouse"]
  },
  "allowed_callers": ["code_execution_20260120"]
}
```